Neither half of the Compliance API's daily Security posture comparison is complete: the Activity Feed can deliver an activity late and does not record every change, and the Security posture endpoint keeps no history. When the attestation activities in your security information and event management (SIEM) store cannot be matched with the endpoint's current results, you keep a record that fills in for the missing piece, apart from the real stored activities. That record is called a placeholder.